The founder of a bakery chain is retiring, and a developer plans one script for the handover: give the new CEO the top position in the company's Claude Enterprise (claude.ai) organization, then delete the founder's membership.

Neither step can run through the Admin API. Three roles are administrative: `owner` (an organization owner), `membership_admin` (someone who can manage the organization's members) and `primary_owner`, which exactly one member holds. They are assigned in claude.ai organization settings, and the API cannot modify or remove anyone who holds one.

Calling `POST /v1/organizations/users/{user_id}` to assign an administrative role, or to change the role of a member who has one, returns 400. The developer drops the script and writes a handover note pointing to organization settings. The chain's other automations check each member's `role` first and skip those three values.